**Q: I'm new to Claude and just hooked up both Gmail and Slack. Can it use them when I'm speaking to it instead of typing?**

Yes, Claude's voice mode can reach the tools you have connected, and Gmail and Slack are the two examples Anthropic gave when it announced the capability in beta on July 23, 2026. Whether you can use both depends on the plan you're on. A Free plan account gets one connected tool in voice mode, so it would not cover the two of them together. On a paid plan, voice mode can use all of your connected tools, which in your case means Gmail and Slack alike.